Missing risk detection in a self-hosted Claude Managed Agents console traces to seven kinds of cause:

1. You use your own authorization service.
2. The server is set up for several tenants or to reject calls with no workspace.
3. The release doesn't include the feature.
4. `risk_detection.serve` is `false`.
5. The database migration wasn't applied.
6. The servers' database role lacks privileges on the new tables.
7. A proxy doesn't pass `/cma-server/console/features` with the caller's `Authorization` header.